At each shift change, a factory's maintenance assistant hands off to the next crew. Its code writes a handover note from the old chat and wants to continue from there on Claude Opus 5.5, without thinking errors.

The simplest design resends none of the old turns. Put your own summary and the next instruction together in one user message:

```python
messages = [{
    "role": "user",
    "content": handover_note + "\n\nList what the night crew should inspect first.",
}]
```

Claude models with preserved thinking run a prefix check, which compares resent thinking blocks with the conversation they came from. This request carries no earlier thinking, so nothing can fail, and the thinking Claude produces afterward is valid.

The result depends on sending only that message. If the app also kept old turns after its note, their thinking would fail the check, because the note replaced the messages that the thinking followed.